**Two sessions on screen, and the diff on a second monitor**

Tomasz is refactoring a payments module in one Claude Desktop Code session and wants a second session next to it for writing tests. He also keeps shrinking the conversation to make room for the list of changed lines, while his other monitor sits empty.

Two additions to Code in Claude Desktop v1.44121.1 (2026-09-02) fit his setup. The View menu gained a Split View submenu, which opens a new session beside or below the current one. Tomasz chooses beside for the test session. The same release let side panes open in a window of their own; this covers the diff, terminal, plan, and preview panes, among others. He opens the diff pane in a separate window and moves it to the second monitor.